Two million input tokens and half a million output tokens cost $22.50 USD on Claude Opus 5 at standard speed, from rates of $5 and $25 per million. In Claude Opus 5 fast mode, at $10 and $50, the job costs $45. Moving the same token counts to Claude Fable 5.2 raises the bill to $36 at its standard $8 input and $40 output rates, or to $72 at its fast mode rates of $16 and $80.